**`events.list` plus a `seen` set for reconnecting clients**

`client.beta.sessions.events.list` in the Python SDK reads a Claude Managed Agents session's history. With async tools, a call can wait on you while the session is `running`, so the latest idle might omit it and the history is where to find it. A `seen` set of event IDs prevents double starts, but a restart empties it, and the history lists answered calls too. Check your own record first. For a recorded call, send its result, or an error result saying the outcome is unknown if the work was lost.

```python
history = [e for e in client.beta.sessions.events.list(session.id) if e.processed_at]
```